A misspelled tool name in a web fetch URL filter on Claude Platform is not ignored: the whole request fails with an error. The same happens when the name refers to the wrong kind of tool, because filters on `client_tool_results` must point at client tools and filters on `server_tool_results` must point at `web_search` or `web_fetch`. Each referenced tool must be declared in the request's `tools` array. These names sit in `tool_reference` objects inside the `url_sources` parameter, written like this:

```json
{ "type": "tool_reference", "name": "web_fetch" }
```